Whether assumptions like normality will be checked, and whether a correction such as a transformation or nonparametric tests will be applied, are decisions a protocol can state as part of its overall statistical plan. Another is where covariates get pre-specified: in the protocol's analysis subsections or later in a Statistical Analysis Plan (SAP). Section 9.4.1 of the clinical trial protocol template in Anthropic's clinical-trial-protocol skill, in the anthropics/healthcare repository, recommends addressing these points as appropriate.